Suppose a platform registers an active US business that it onboarded on November 2, 2024 and knows as `user_12345`. Those five details are nested together in one object, while the customer's name and the metadata map stay outside it as top-level fields. The nested object is `external_user_details` in the Claude API's beta Create User Profile request. One exception applies: requests under the legacy `user-profiles-2026-03-24` or `user-profiles-2026-08-18` beta headers cannot send that object and take a top-level `external_id` instead.

```json
{"external_user_details": {"account_status": "active", "country": "US", "entity_type": "business", "onboarded_at": "2024-11-02T08:15:00Z", "reference_id": "user_12345"}, "metadata": {}, "name": "Example User"}
```